**Verifying availability in the chosen wrapper mode**

Whether a given node or function is available in the wrapper mode a project has selected is something to confirm when building a Zoom Meeting SDK integration in Unreal, where the wrapper is the Unreal-side layer over the SDK. This check opens the list headed "Blueprint/C++ Guardrails" in the Unreal Join/Start Pattern, an example file that belongs to the Meeting SDK skill of the Zoom plugin for Claude, a partner-built plugin in the anthropics/knowledge-work-plugins repository.